**Worked example: attributing a resale customer's traffic on the Claude API (Python)**

A gateway resells Claude API access, and Example Corp has just signed up. Requests that carry no user profile are attributed to no customer at all. The gateway therefore creates a user profile, a record under `/v1/user_profiles` that represents one end customer. With attribution in place, a safety enforcement action can apply to Example Corp instead of to the gateway's whole organization.

```python
profile = client.user_profiles.create(
    name="Example Corp",
    access_type="passthrough",
    external_user_details={"reference_id": "cust-123"},
)
message = client.messages.create(
    model="claude-opus-5-6",
    max_tokens=16000,
    messages=[{"role": "user", "content": "Hello"}],
    user_profile_id=profile.id,
)
```

The first call is `POST /v1/user_profiles`. It passes `access_type="passthrough"` because Example Corp is purchasing API access from the gateway. Had Example Corp been a user of a product built on Claude, the argument would be dropped and the default, `application`, would apply.

The response holds an ID that begins with `uprof_`. The two calls are shown together for brevity, but creation belongs at signup and should happen once. Since the call isn't idempotent, the gateway saves `profile.id` on its own record for the customer and reads it back later.

The second call shows what each Example Corp request needs from then on. At the HTTP level the ID goes in the `anthropic-user-profile-id` header. The SDKs and the `ant` CLI offer a `user_profile_id` argument for it, spelled in each SDK's casing.